**I switch between a login and an API key in Claude Code. Sending feedback now fails with "the server did not accept the credentials this session uses". How do I tell which one it's using?**

Run `/status` at the Claude Code prompt. It shows which login, token, or API key the current session sends.

Two continuations of `Couldn't send feedback` indicate refused credentials:

- `: the sign-in this session uses is not allowed to send feedback`
- `: the server did not accept the credentials this session uses`

In both cases `/status` is the step to take. Your report should be considered not received, since the feedback service didn't confirm it.